**If Anthropic loses access to our customer-owned bucket, API traffic in that workspace carries on as normal, doesn't it? It's only storage.**

Don't count on that. You are allowed to remove Anthropic's access to a customer-owned bucket under Enterprise Frontier Safeguards (EFS, in beta), but doing so can interrupt service. For Sealed Safety Data (prompts, responses, and model reasoning encrypted in Anthropic's format), requests in the affected workspace may be refused until access is restored.

When you do want to remove access, follow the procedure titled "Stop using your bucket" and carry out its steps in the order given. That applies whether the bucket is on Amazon S3 or on Google Cloud Storage.